**How to audit sandbox code before December 14, 2026**

Teams using Claude Managed Agents (beta, header `managed-agents-2026-04-01`) with `limited` networking in their cloud sandboxes have a date to plan around. The Claude API rejects some calls made from these sandboxes, but before December 14, 2026 it still accepts many of them. One example is a Messages API call that uses a key from the company's second Claude organization. Such calls should leave the sandbox ahead of that date.

1. Confirm that the restrictions apply. They do when the allowed-hosts list lets sandbox code reach `api.anthropic.com` and that code calls the Claude API.

2. Search the sandbox code for these patterns:
   - a key or token issued by a Claude organization other than the one running the session
   - calls that create or update agents, sessions, environments, or deployments
   - API calls that save vault credentials or change memory stores
   - redemption of a fallback credit
   - a self-hosted worker running inside the sandbox

   These are examples of affected cases, so review other Claude API calls as well.

3. Inventory every kind of credential. A search for API keys alone is incomplete, because Claude API access tokens and other Claude credentials can also fail on the restricted calls.

4. Judge each call by what it does and whose credential it carries, and set aside whether it succeeds today. Some errors arrive at sandboxes in stages, so a passing test run does not show that a call is safe to keep.

5. Move each affected call out of the sandbox.